# Memo to a tool author: your report export on Claude Managed Agents

Your export can take ten minutes, which is past 325 seconds, and customers depend on this client. We therefore run it through Anthropic's TypeScript reference custom tool loop for Claude Managed Agents (`client.beta.sessions`). Here is what that means for your code.

**When it starts.** The loop computes a state with `states.get(call.id) ?? call.evaluated_permission`, where `states` holds what the session's events say about each call. Your tool runs only for an `agent.custom_tool_use` call in state `"allow"`. State `"ask"` prompts the user first, as it does for any call type. Denied and closed calls get no step, nor do non-custom calls outside `"ask"`. Any other value on a custom call rejects with `Not running ${call.id}: its permission is ${state}`.

**What happens to errors.** Throwing is fine, because the loop tries to report back either way:

```typescript
try {
  text = await callTool(call.name, call.input, signal);
} catch (error) {
  text = `Tool failed: ${error}`;
  isError = true;
}
await send({
  type: "user.custom_tool_result",
  custom_tool_use_id: call.id,
  content: [{ type: "text", text: text || "(no output)" }],
  is_error: isError
}, signal);
```

Here `send` is the loop's wrapper around `events.send`.

**When to stop.** `signal` comes from an `AbortController` that belongs to this step alone, stored under `${step.name} ${call.id}`. It aborts when the step is no longer needed or the loop ends, and your export should stop then. `approvedByUser(call.name, call.input, signal)` has the same duty, and the signal also reaches `events.send` and the retry sleep. An error that escapes a task which wasn't aborted triggers `process.exit(1)`.

**What a crash does.** The loop rebuilds call state from session events after a reconnect or restart. If the process dies during your export, the export runs again, so make it safe to repeat.